**Agent updates and the `tools` array**

An agent update in Claude Managed Agents (beta) replaces the whole `tools` array (`Tools` in the C# and Go SDKs). It does not merge new entries with old ones, so the request must contain every entry you want to keep, including the built-in toolset, MCP toolsets and custom tools. The update also reaches only new sessions. A session that already exists is unaffected by it and has to be tightened separately by updating that session's tools.